A targeted `terraform destroy` removes only Anthropic's grants from a Google Cloud bucket used for Enterprise Frontier Safeguards (EFS, in beta). Run it after the Anthropic account team confirms that Anthropic has stopped using the bucket, with your last apply's values:

```bash
terraform destroy \
  -target=google_storage_bucket_iam_member.object \
  -target=google_storage_bucket_iam_member.list \
  -target=google_storage_bucket_iam_member.bucket \
  -target=google_storage_bucket_iam_member.review_object \
  -target=google_storage_bucket_iam_member.review_bucket \
  -var "project_id=acme-claude-storage" \
  -var "project_number=123456789012" \
  -var "organization_id=8a3f2c1e-5b7d-4e9a-a1c6-2f4e8d0b7c35" \
  -var "bucket_name=acme-claude-retention" \
  -var "region=us-east5"
```

The plan must add nothing, change nothing, and destroy only `google_storage_bucket_iam_member` resources.